A sales operations lead needs her reps to see who reports to whom inside each customer account. Buying a tool looks expensive, and she assumes that building one in Salesforce would be a project of several months.

Anthropic's Revenue Operations (RevOps) team offers a point of comparison. Anthropic reports that the team used Claude Code to shrink work that typically takes months into days. In its example, a single RevOps engineer built an entire Salesforce application in under a week. The application included an org chart solution that, according to Anthropic, would typically cost hundreds of thousands annually. These figures are Anthropic's account of its own team, published in its Enterprise AI Transformation Guide.